Refusal responses on the Claude API have a defined set of fields and defined rules for when a refusal arrives. They also surface in several features of Claude Platform: batches, threads, compaction, and Managed Agents. How a refusal shows in each of those four features is specified as part of the same reference topic, which is titled Refusal responses.